Falling back to another model is the recommended response when Claude declines a Messages API request. Before retrying on the fallback model, inspect `stop_details`, a top-level field of the response. The value that triggers this path is `stop_reason: "refusal"`. These steps hold for standard requests; under Resumable Messages, a beta feature in which one turn can span several requests, that feature's own procedure governs refusals.